**Q: What's the minimum code to get an embedded Zoom meeting into an element on my page?**

With the Zoom Meeting SDK for Web, you use Component View, its embeddable UI components. The quick start in the Meeting SDK web reference of the partner-built Zoom plugin for Claude imports `ZoomMtgEmbedded`, creates a client, initializes it with `zoomAppRoot` set to a DOM element, and then joins:

```javascript
import ZoomMtgEmbedded from '@zoom/meetingsdk/embedded';

const client = ZoomMtgEmbedded.createClient();

await client.init({
  zoomAppRoot: document.getElementById('meetingSDKElement'),
  language: 'en-US',
});

await client.join({
  sdkKey: SDK_KEY,
  signature: signature,
  meetingNumber: meetingNumber,
  userName: 'User',
  password: password,
});
```

Both `init` and `join` are awaited, in that order. The `join` call takes `sdkKey`, `signature`, `meetingNumber`, `userName` and `password`, and the signature comes from your authentication backend.